**How do I know whether one of my customers is allowed to use Enterprise Frontier Safeguards?**

*New to this. We're a platform on Google Cloud and a client asked for EFS. Is there something to check?*

Yes, Anthropic has an eligibility list. For Enterprise Frontier Safeguards (EFS, in beta) on Claude Models on Google Cloud (Google managed), download that list and match your client against it. EFS calls the companies you serve Claude to "end customers", and you do this check for each one you onboard.

Hold on to the list's ID, which starts with `elst_`. You'll pass it as `eligibility_list_id` when you create the end customer's user profile and mark it as eligible. If the client doesn't appear on the list, ask your Anthropic account team.